A training coordinator at a logistics firm is assembling a reading list for next year's staff workshops and finds an old bookmark to a hands-on course about writing prompts for Claude. She wants to know whether it is still current before she assigns it.

The bookmark leads to Anthropic's Prompt Engineering Interactive Tutorial, in the GitHub repository `anthropics/prompt-eng-interactive-tutorial`, and the course is not current. A warning at the top of its README reads "No longer maintained." The notice explains that the tutorial was written for models that have been retired, and it says the repository will be archived on or after December 21, 2026. That date is the earliest point for archiving, not a fixed day. For her list, she can turn to the two resources the notice names: "Prompting best practices" and Claude Academy at academy.claude.com.